Field technicians for a heating-repair company ask an assistant, built on the Claude API, how to diagnose boiler faults. Its system prompt holds the full service handbook, and the developer plans to replace that text with a lookup tool so that every request starts smaller.

That plan is progressive disclosure: material loads only when the model asks for it. A shorter prefix does not guarantee a cheaper finished task, since the model may now spend extra discovery turns fetching what it used to read inline. On the workload in Anthropic's cookbook, putting the manual behind a tool cost the same as caching it with an explicit cache breakpoint, and accuracy fell.

The developer should run both versions against an eval of real fault questions, compare cost per completed task and accuracy together, and keep the lookup tool only if it wins.